Passing a spec-conformance check made the developer of a marina's berth-inquiry assistant confident that his identity tokens were complete. Each one names the workload and its intended recipient, and he plans to hand them to the Claude API as they are.

Workload Identity Federation (WIF) with SPIFFE asks for more than the spec does. A JWT-SVID, the signed JWT form of a SPIFFE identity, has `sub` defined as the workload's SPIFFE ID, and `aud` is supplied by the caller at fetch time. Anthropic requires two further claims, `iss` and `iat`, and the JWT-SVID spec mandates neither. A conformant token can therefore lack them.

His fix is in the issuer's configuration, which must populate both. With SPIRE, `iss` comes from the `jwt_issuer` server setting and `iat` is set automatically. On another SPIFFE implementation, he configures it to emit both claims.